Grace, a site reliability engineer, can tell from her logs that Claude Code used a tool during a session. She can't tell what arguments it passed, and she has been asking developers to paste them into chat.

Claude Code leaves tool input arguments and parameters out of its OpenTelemetry export by default. This variable includes them:

```bash
export OTEL_LOG_TOOL_DETAILS=1
```

The data goes only to the endpoint Grace configures, never to Anthropic. Arguments may still contain sensitive values, so she configures her telemetry backend to filter or redact these attributes as needed.

Some tool names appear even with the flag off. In sessions that Claude Desktop owns, tool events name Desktop's in-process servers and their tools regardless. The mobile simulator action event likewise includes some arguments either way.